Halfway through a Zoom server project for a recruiting firm, Elias keeps hitting questions that go beyond the framework: which grant type to pick, what a request body should contain, how a bot should present itself. He also wants a quick check before he debugs.

The `rivet-sdk` skill in the partner-built Zoom plugin for Claude covers Zoom Rivet, a Node.js server framework, and chains to four sibling skills for neighboring topics. The `oauth` skill handles OAuth architecture and grant selection. The `rest-api` skill covers API endpoint semantics and request payload details. Team Chat app cards, command and bot UX belong to `team-chat`, while `video-sdk` covers Video SDK API-specific behavior and BYOS context. For the quick check, the `rivet-sdk` skill has its own `RUNBOOK.md`, a 5-minute preflight and debugging checklist.